**Dollars or percentages: which view should I look at?**

*Claude drew my budget scenarios with a $/% switch at the top. Isn't that just the same data twice?*

The data is the same, but each view answers a different question. In the side-by-side budget scenario chart that Claude draws in a Claude app chat, dollar mode tells you what gets smaller. Percentage mode tells you whether the organization's balance changes or whether everything simply shrinks in proportion. If a grant loss is cut evenly, programs drop in dollars while the 60/25/15 split stays the same in percentages. Flip between the two to separate "we're smaller" from "we're a differently weighted organization."